**Review: adding a `CLAUDE.md` so Claude Tag follows repository conventions**

A teammate proposes this file at the root of `acme/data-pipeline`, a GitHub repository that Claude Tag works on from Slack:

```markdown
# Conventions
- Keep export code in the export module.
- Every pull request must carry the export label.
- The tests need a database client.
```

**Comment on the file as a whole.** The location and subject matter are right. File layout, pull request labels, and dependencies to install are the kinds of convention that belong in a root `CLAUDE.md`, which Claude Tag picks up after cloning the repository.

**Comment on the layout line.** Approved as written. It describes where code goes, and guidance suits that purpose.

**Comment on the label line.** The word "must" asks for more than this file can deliver, because a `CLAUDE.md` is guidance and not a gate. The line can stay so that Claude knows the convention. If an unlabeled pull request is unacceptable, please make the label a repository rule. A check that has to pass needs the same treatment.

**Comment on the database line.** This names the dependency without saying how to get it. If the client isn't among the standard tools preinstalled in Claude Tag's sandbox, write the actual install commands here. Claude will run them when the work calls for that tool. A missing language runtime would be handled the same way.

**Follow-up suggestion.** If the team has skills for Claude, commit them under `.claude/skills/`. That folder's skills load when Claude Tag clones the repository, which makes them usable in sessions that have it.